A support-ticket server written by Amara asks the connected chat app to have its language model summarize long threads. Before a refactor, she wants to tag every type involved in that request and its reply.

She is using Sampling, the Model Context Protocol (MCP) feature that lets a server request LLM completions from the client. SEP-2577 (created 2026-04-14, Final) deprecates these request and message types:

- `CreateMessageRequestParams`: parameters for `sampling/createMessage`
- `CreateMessageRequest`: the server-to-client sampling request
- `CreateMessageResult`: the result
- `CreateMessageResultResponse`: the JSON-RPC response wrapper
- `SamplingMessage`: a message in a sampling conversation
- `SamplingMessageContentBlock`: the content block union for sampling messages

They are annotated, not removed, so her summaries keep working through the deprecation period. As an alternative, the proposal points to integrating directly with LLM provider APIs. It is a historical record; the current MCP specification governs.